**Reference: stop reasons in a Python advisor tool loop**

An agent loop for the beta advisor tool, where an executor model can consult an advisor model server-side, branches on `stop_reason` after each `client.beta.messages.create` call.

| `stop_reason` | Loop action |
| --- | --- |
| `pause_turn` | `continue`; re-sending lets the API finish the pending server tool |
| `tool_use` | Run your tools, append results, possibly append a reminder (the nudge) |
| Anything else, such as `end_turn` or `max_tokens` | `break` |

```python
tools = [{"type": "advisor_20260301", "name": "advisor", "model": "claude-opus-5-6"}]  # plus your tools
advisor_called = False
for turn in range(1, MAX_TURNS + 1):  # MAX_TURNS = 10
    response = client.beta.messages.create(
        model="claude-haiku-5-5", max_tokens=4096,
        betas=["advisor-tool-2026-03-01"], tools=tools, messages=messages,
    )
    messages.append({"role": "assistant", "content": response.content})
    advisor_called = advisor_called or any(
        b.type == "server_tool_use" and b.name == "advisor" for b in response.content
    )
    if response.stop_reason == "pause_turn":
        continue
    if response.stop_reason != "tool_use":
        break
    results = run_your_tools(response.content)
    if results:
        messages.append({"role": "user", "content": results})
    if turn == NUDGE_TURN - 1 and not advisor_called:
        messages.append({"role": "user", "content": NUDGE_TEXT})
```

Here `run_your_tools` is your dispatcher, returning one `tool_result` per `tool_use` block. `NUDGE_TEXT` is the reminder, and `NUDGE_TURN` is the assistant turn it precedes. The `advisor_called` flag turns true once a `server_tool_use` block named `advisor` appears and stays true afterward.

A `max_tokens` stop needs cleanup, because the truncated assistant turn is already the last entry in `messages`. Sending it again in that position counts as a prefill, and Claude 4.6 and later models reject prefills. Remove that turn and retry with a larger `max_tokens`. Alternatively, if the truncated turn has no `tool_use` block, keep it and add a new user message to continue the response.